**Q: What sandbox settings exist for masking credentials such as JWTs or AWS keys in the Claude Agent SDK for TypeScript?**

Version 0.3.224 added three groups of sandbox credential-masking fields to `Settings`:

- **JWTs:** `decode: 'jwt'`, used with `maskClaims`.
- **Environment variables:** `extract` and `onExtractNoMatch`, both set on `envVars`.
- **AWS:** `awsPairs` and `sigv4`, which are for AWS SigV4 re-signing.

For a JSON Web Token, the pair to look at is `decode: 'jwt'` and `maskClaims`. For AWS requests signed with SigV4, look at `awsPairs` and `sigv4`. All of these fields need version 0.3.224 or later, since earlier `Settings` types do not have them.